**A loop that lists threads every few seconds**

Calling the thread list on a timer is the wrong tool for tracking a long workflow run (one execution of a program the agent wrote) in Claude Managed Agents (beta); the session's event stream serves that purpose. Every poll has a cost, whether it fetches the session, its threads or their events, because those retrieve and list calls are counted against the read limit for Managed Agents endpoints.